**One timing cause, two possible statuses**

A 503 that won't clear on Claude Platform on AWS and a lasting 404 on either Claude Platform on AWS or Claude Models on Google Cloud (Anthropic managed) can share an explanation when you read a flagged message through the Safety Cases API. Compare the time you sent the message with the workspace's history. The message may predate the moment the workspace began using its safety data bucket.